A biostatistics fellow is asked to spell out when a phase 3 trial may stop early, whether because the treatment clearly works, because success looks unlikely, or because participants are being harmed. Anthropic's clinical-trial-protocol skill for Claude Code assigns a different interim analysis method to each case.

For efficacy, it calls for a group sequential design with O'Brien-Fleming or Lan-DeMets alpha spending. Alpha spending divides the allowed false-positive rate across the looks, so overall alpha is maintained at 0.05. For futility, it uses a conditional power approach, which estimates the chance of eventual success given the data so far, and the trial stops if that falls below a chosen threshold. The skill gives 20% as an example. For safety, the DSMB (data and safety monitoring board) reviews unblinded data, with no formal boundary. Protocols the skill generates are preliminary and do not replace review by a professional biostatistician.